**We're replacing an end customer's user profile on Claude Platform, and the old one is attached to a workspace. Can I just point that workspace at the new profile?**

You can't, because a workspace's attached user profile can't be changed. Files and other data don't move between workspaces either.

For an end customer who is staying with you, start by setting up a new workspace for their new user profile and moving their requests to it. Then deal with the old side: take what you need out of the old workspace, delete what you have to erase, archive it, and delete the old user profile. Moving the traffic comes first because archiving stops all requests through the old workspace.